# How to write the gotchas section of an Agent Skill

A gotcha is an environment-specific fact that defies a reasonable assumption. In many Agent Skills, a list of gotchas is the most valuable content the skill has.

**1. Write corrections, not advice.** Each entry should fix a specific mistake that the agent will make unless someone tells it otherwise. "Handle errors appropriately" is general advice and does not belong in the list.

**2. Name the exact tables, fields and endpoints.** A finished section looks like this:

```markdown
## Gotchas

- The `users` table uses soft deletes. Queries must include
  `WHERE deleted_at IS NULL` or results will include deactivated accounts.
- The user ID is `user_id` in the database, `uid` in the auth service,
  and `accountId` in the billing API. All three refer to the same value.
- The `/health` endpoint returns 200 as long as the web server is running,
  even if the database connection is down. Use `/ready` to check full
  service health.
```

**3. Put the list in `SKILL.md`.** That file holds the skill's main instructions, and its full body loads when the skill activates, so the agent reads the gotchas before it meets the situations they describe. A separate reference file can work if the skill says when to load it. The risk is that, for a non-obvious issue, the agent may not recognize that the trigger has occurred.

**4. Grow the list from real runs.** Whenever the agent makes a mistake that you have to correct, record that correction as a new gotcha. Few changes improve a skill as directly from one iteration to the next.